**Q: Our finance team prefers bank transfers. Can I pay that way when I upgrade from Claude Team to self-serve Enterprise?**

Not for the upgrade itself. The migration from a Claude Team plan to a self-serve Enterprise plan accepts credit card payments only. During the flow you'll see the payment information saved from your earlier Team plan payments, and clicking the pencil icon lets you change it. The choice widens once the migration is finished: an organization on self-serve Enterprise can then pay with a credit card, a debit card, or a bank transfer. Have a credit card ready for the upgrade and choose bank transfer afterward.